**I've been hunting for a SPIRE option that switches on `iat` and can't find one. Anthropic needs it, doesn't it?**

Anthropic's Workload Identity Federation does require `iat` on JWT-SVIDs (SPIFFE identities issued as signed JWTs), but you have nothing to switch on: SPIRE sets `iat` automatically. The claim you do configure is `iss`, which Anthropic also requires for Claude API access. It comes from the `jwt_issuer` setting on SPIRE Server:

```text
server {
    trust_domain = "prod.example.com"
    jwt_issuer   = "https://oidc-discovery.prod.example.com"
    # ...
}
```

This snippet shows only the relevant lines of `server.conf`. Whatever you put in `jwt_issuer` becomes `iss` in every JWT-SVID the server issues, so point it at your OIDC Discovery Provider's public URL.